Marco is mapping Slack traffic into an agent's remote session. A post from another Claude session is marked `world_event`, and he expected `peer_agent`.

He is reading `authority` from the Compliance API's remote session messages endpoint (`GET /v1/compliance/apps/sessions/remote/{claude_remote_session_id}/messages`). It sits in a `delivery` of type `poll_event`, an event delivered with or without a Poll tool call: another person's Slack message, another bot's post, a wake-up, or an event from a subscribed source. The field says how the session treats the event, not who sent it, and a Claude session's Slack post is `world_event`.

- `human_principal`: a person trusted to direct the session on its user's behalf.
- `human_other`: a person not treated as directing it for this event.
- `peer_agent`: treated as another agent.
- `world_event`: treated as observed rather than sent.

Null means no class, or an unlisted one, was recorded. For the origin, Marco should read `sender`.